An alert fires at a furniture retailer whenever anything is deleted from the transcripts area of its bucket, and the team behind its Claude-powered design assistant wants to tell setup-check activity apart from other deletions.

For a customer-held bucket under Enterprise Frontier Safeguards (EFS) on Claude Platform, the Amazon S3 Terraform setup file gives the check both its own identity and its own prefix. Acting as source identity `anthropic-efs-transcripts-check`, the transcripts role handles its probe only under `transcripts/test-setup/*`:

- `SetupCheckWritesItsProbe` allows `s3:PutObject`, provided the write uses SSE-KMS (`aws:kms`), names the bucket's key ARN and carries `If-None-Match`.
- `SetupCheckListsItsProbe` allows `s3:ListBucketVersions` on that prefix.
- `SetupCheckRemovesItsProbe` allows `s3:DeleteObject` and `s3:DeleteObjectVersion` there.

These statements can be read in the review-only published copy, while the retailer runs only the file from the **Connect storage** dialog box.